**Public links that break when a Claude account moves**

Over the past year Yuki, a consultant, has emailed clients public links to Claude chats and published a pricing calculator that Claude made inside a chat. She is about to move her personal Claude account into her firm's Team organization and expects those links to carry on.

They will break. In a migration to a Team or Enterprise organization, public share links to chats stop working permanently. So do the public links of published legacy artifacts, meaning artifacts made in a chat. She can't republish the calculator afterward, because publishing a legacy artifact isn't available on Team and Enterprise plans. Pending share invites don't move either.

Before she migrates, Yuki should save a copy of anything she has published as an artifact and send the publicly linked content to her clients another way.